Olek looks after a monorepo in which several teams have written CLAUDE.md files and rule files for Claude Code. A colleague complains that Claude ignored a naming convention. Olek can't tell whether Claude overlooked the instruction or never received the file, and asking Claude what it remembers feels like guesswork.

The InstructionsLoaded hook gives him a record. In Claude Code, a hook is deterministic code that runs at a fixed point in a session, and the InstructionsLoaded event fires when a CLAUDE.md or rule file loads. That makes it handy for auditing what actually made it into context.

Olek registers a hook for InstructionsLoaded in a settings file. If he puts it in `.claude/settings.json` and commits it, his teammates share it. He then runs `/hooks` in Claude Code to check that the hook is registered.